Suppose a developer using the Claude API has a particular web address and wants Claude to read what is published there. Bringing live web content from specific URLs into Claude's context is the job of the web fetch tool on Claude Platform. The API performs the fetch itself, and the developer can control which domains are reachable with either `allowed_domains` or `blocked_domains` on the tool object, though not both in one request.